**Q: I copy all the parameters from my normal Messages call into the compaction request, and the API refuses it. Which ones have to go?**

Four kinds of setting can't appear on an on-demand compaction request, which is a Claude API call with `compaction: {"type": "summarize"}` and the `compact-2026-09-04` beta header:

- `context_management` can't be combined with on-demand compaction on one request.
- `stop_sequences` is rejected.
- `output_config.format` is rejected.
- `tool_choice` is rejected when its type is `any` or `tool`.

The last three are output controls. They would do nothing on a summarization call, and the API rejects them. Strip these from your copied parameters, but leave the system prompt and tools in place, because those should match the rest of the conversation.